**Can we point Claude Desktop's data folder at a synced drive or the roaming profile so Claude for Government users keep their chats when they change laptops?**

No. The application data directory, where Claude Desktop keeps conversations and projects, can't be moved. Its location is fixed for each user and sits outside the Windows roaming profile, and conversations and projects don't sync between devices.

To back up a user's data or carry it over to a new laptop, copy the folders that hold it using your endpoint management tools. Be careful with the destination: on the new device, the copy replaces any Claude Desktop data that is already there.